**Three Zapier Views Compared: Does Claude Cowork Change What It Means to Be Good at a Job?**

Anthropic asked three Zapier employees whether Claude Cowork, the product that lets Claude work with local files and complete tasks autonomously, changes what it means to be good at their jobs. Each gave a personal answer with a different emphasis.

| Speaker | Role at Zapier | Main emphasis |
|---|---|---|
| Matt Brown | Senior Manager of Influencer Marketing | Knowing where to aim the tools |
| Joe Stych | Head of Product Marketing | Choosing which work to do |
| Larisa Cavallaro | AI Automation Engineer | Access, and clarity about the goal |

Brown framed his answer as a prediction about marketers. The ones who win, he said, "will be the ones who know what to point the tools at, not the ones waiting for an engineer to build it for them."

Stych was brief. Being good at the job looks different now, he said: "It's less about doing the reps and more about knowing which reps to do."

Cavallaro gave the longest reply. She called speed and scale the most obvious shift and access the deeper one, since she could now work with layered data in ways previously closed to her, produce clear visual reports in minutes rather than waiting on someone else, and back an argument with evidence. In her view the barrier between "having an idea" and "shipping something" had collapsed, and the important skill had become knowing clearly what you want to accomplish and directing toward it, rather than knowing how to do every step. She qualified this by saying execution is still real work, while the ceiling on what one person can ship had moved dramatically.